RPG Maker Helper by oasis-b is a plugin listed in the Claude marketplace. According to its listing, it lets Claude explain an RPG Maker MV or MZ project and find the bugs in it, covering events, switches, items, maps and plugins. Explanations are given in the words of the RPG Maker editor. The plugin is read only.